**Decision guide: choosing a Claude Tag write request**

Each goal below maps to a request in Anthropic's beta Organization API for Claude Tag.

**Changing one setting on a Slack channel.** Use Update Slack Channel, `POST /v1/organizations/claude_tag/slack_channels/{id}`, and send only that setting. Anything omitted stays unchanged. A group direct message is not a valid target, since it takes no settings and returns 400.

**Changing one setting on a Slack workspace.** Use Update Slack Workspace, `POST /v1/organizations/claude_tag/slack_workspaces/{id}`. It is also a partial update that leaves omitted settings alone.

**Making a channel or workspace inherit a setting again.** Send that setting as null through the matching update. Null clears the stored value, while omission keeps it.

**Changing several settings together.** Put them in one update. On either endpoint, a single refused value means none of the request's settings are stored.

**Keeping Claude out of a channel.** Do not use Remove Slack Channel, `DELETE /v1/organizations/claude_tag/slack_channels/{id}`, for this. The removal erases the channel's own `enabled: false` together with its other settings. The channel goes back to inheriting, and the next time Claude uses it, Claude can set it up again under a new identifier.

**Retrying a failed Bundle creation.** Do not resend `POST /v1/organizations/claude_tag/bundles` right away. Bundle names need not be unique, as two Bundles can share a `display_name`, and a repeated request creates a second Bundle. After a timeout or a 5xx error, Anthropic's API reference advises a brief wait and a listing of the Bundles before the request is sent again.